**Q: We're on a Claude Team plan and the team as a whole has hit a cap. I have a limit reset available. If I use it, will that unblock everybody?**

No. Some Claude Team plans have shared daily and weekly limits that apply to the whole team's total usage, and a limit reset doesn't clear them. A limit reset is an occasional offer for eligible plans that restores usage by type: the five-hour session limit, the weekly usage limit, or weekly usage spent on Fable models. The team-wide shared limits fall outside all three types. Before you use the reset, work out which limit is actually stopping you, because once it's used you can't undo it.